**Decision guide: replace `fetch` or configure it in the Anthropic TypeScript SDK?**

The Anthropic TypeScript SDK (`@anthropic-ai/sdk`) expects a global `fetch` function to exist by default. Which customization fits depends on what you want to change.

**You want a different `fetch` implementation.** There are two routes. Polyfilling replaces the global function:

```typescript
import fetch from "my-fetch";

globalThis.fetch = fetch;
```

Passing the function to the constructor hands it to the client directly:

```typescript
import fetch from "my-fetch";

const client = new Anthropic({ fetch });
```

**The implementation is fine, but its options need adjusting.** Supply a `fetchOptions` object holding `RequestInit` options. No override of `fetch` is involved. The object is accepted when the client is created and also when a request is made. If both are given, the options on the request override those on the client.

**You need a proxy.** This is a case for `fetchOptions`, using options specific to the runtime. Bun accepts the address directly:

```typescript
const client = new Anthropic({
  fetchOptions: { proxy: "http://localhost:8888" }
});
```

Deno wants the address wrapped in an HTTP client, which is then passed under the `client` key:

```typescript
import Anthropic from "npm:@anthropic-ai/sdk";

const httpClient = Deno.createHttpClient({ proxy: { url: "http://localhost:8888" } });
const client = new Anthropic({
  fetchOptions: { client: httpClient }
});
```

Node.js uses a third form, in which a `ProxyAgent` from `undici` 7 is passed as `fetchOptions.dispatcher`.